# Code review: a Create User Profile request body

This body was proposed for `POST /v1/user_profiles`, the beta Claude API endpoint that registers a platform's end customer. The customer is an individual in France, and the platform itself is in the United States.

```json
{
  "access_type": "application",
  "external_user_details": {
    "country": "us",
    "onboarded_at": "2025-11-03"
  },
  "metadata": {
    "plan": "pro",
    "seats": 1,
    "note": ""
  }
}
```

**`country` has two problems.** The value must match `^[A-Z]{2}$`, an upper-case ISO 3166-1 alpha-2 code, and `us` is lower case. Changing it to `US` would pass the check and still be wrong, because the field describes the entity's country as the platform determines it, not the platform's own. Validation covers the form alone (two uppercase ASCII letters), so the API would not catch that mistake.

**`onboarded_at` is incomplete.** A bare date is not enough; the field needs a complete RFC 3339 timestamp, and that timestamp can be at most 1 minute in the future. This is an `application` profile, so the moment to send is when the end-user signed up. A `passthrough` profile, which identifies a company the platform resells Claude access to, would send the time the company became the platform's customer.

**Two `metadata` values break the rules.** Values have to be non-empty strings. `seats` is a number and `note` is empty. The remaining limits (16 keys, 64 characters per key, 512 characters per value) are met.

The corrected body:

```json
{
  "access_type": "application",
  "external_user_details": {
    "country": "FR",
    "onboarded_at": "2025-11-03T14:20:00Z"
  },
  "metadata": {
    "plan": "pro",
    "seats": "1"
  }
}
```